**How to Deliver a Zoom Video SDK Product on Android, iOS, macOS, and Unity**

These steps follow the four-step delivery model recommended in "Native Video SDK Multi-Platform Delivery", a guide in the Zoom plugin for Claude.

**Step 1: Fix the token contract.** Begin on the backend by standardizing the token service contract. The guide lists what the contract covers: `sessionName`, `userName`, and role/claims.

**Step 2: Align the session lifecycle.** Each platform has a session state machine, meaning the ordered set of states that a session passes through. Keep it consistent everywhere, in this sequence:

```
init -> join -> media -> leave
```

**Step 3: Lock versions and check compatibility.** Version-lock the release for each platform, and run compatibility checks before the rollout, not after it.

**Step 4: Keep fallbacks per platform.** Maintain a fallback plan on each platform for APIs that have been renamed or deprecated.

**What to hand over.** The guide closes with an output checklist of four deliverables:

1. A shared auth/token contract spec.
2. Platform-specific session lifecycle docs.
3. An upgrade runbook that includes a rollback plan.
4. A known incompatibility matrix.

The first two items differ in scope. The auth/token spec is shared, matching the standardized contract from step 1. The lifecycle docs are written per platform, even though step 2 asks every platform to follow the same init, join, media, leave order.